**Stopping the step-by-step prompts in Cowork**

*Is there a way for Claude to just get on with a Cowork task without asking me at each step? My teammate says the option isn't in her selector.*

Yes, that is **Automatically approve** mode, in which Claude keeps working without stopping to ask about each step. Members can switch modes within any session.

On Team and Enterprise plans where Chat and Cowork are separate options, the setting **Allow "Automatically approve" mode** in **Organization settings > Capabilities** controls whether members can use it. It's on by default. When it's off, the mode doesn't appear in members' selector, so ask an owner to check it.

Organizations that have enabled HIPAA should check the Unified Claude Coverage for HIPAA customers terms.